**Q: Porting a Python prototype that uses `AnthropicVertex` to Rust, and a teammate may redo it in Ruby. Is the class called the same thing everywhere?**

**A:** It isn't. `AnthropicVertex` is the general name through which the Anthropic client SDK supports Claude Models on Google Cloud (Google managed), but six languages use their own. For your Rust port, use `vertex::Client`. Your teammate's Ruby version would use `Anthropic::VertexClient`.

The full set of language-specific names:

| Language | Name |
| :-- | :-- |
| Rust | `vertex::Client` |
| Ruby | `Anthropic::VertexClient` |
| PHP | `Anthropic\Vertex\Client` |
| Java | `VertexBackend` |
| Go | `vertex.WithGoogleAuth()` |
| C# | `AnthropicVertexClient` |

Each one comes from a package that you install for that language. In Rust, for instance, that means adding the `anthropic` crate with the `vertex` feature.